The `tool_choice` types `any` and `tool` depend on forced tool use, which not every Claude model supports. A model without forced tool use returns a 400 error for either type. On such a model, allow at most one tool call instead, using the `auto` type with parallel tool use disabled:

```json
{"type": "auto", "disable_parallel_tool_use": true}
```

Claude may then call one tool or answer in plain text.